**Q: My self-hosted Claude Managed Agents worker fails the work item, and I notice an empty `/mnt/memory/user-preferences` that I made earlier while testing. It's empty, so it can't matter, right?**

It matters. If anything already exists at a memory store's path, even an empty directory, the worker fails the work item.

That path is the store's `mount_path` (`mountPath` in Java and PHP, `MountPath` in C# and Go), and the worker manages it. It creates the directory when it claims a session and removes it when it finishes with that session. Remove the folder that you made, and never create a store's directory yourself. Your part is only the writable parent, `/mnt/memory`. Memory stores in self-hosted sandboxes are in beta on the Claude API.